Two features ship in a personal-styling app. One builds its entire prompt from the individual shopper's wardrobe, and the other converts clothing sizes using a two-line instruction. The developer considers adding a boot-time call to make both respond faster.

That call would be a Claude API cache pre-warm, a `max_tokens: 0` request that writes a shared prompt prefix (the unchanging opening of the prompt) to the cache before real traffic arrives. Neither feature gains much from it.

The wardrobe feature's prefix varies per user, so nothing shared exists to warm; the same holds for any prefix that differs per request. The size converter has the opposite problem. When a prefix is small or below the cacheable minimum, the penalty of a cold write is negligible, so there is almost no delay to remove. Pre-warming needs a shared prefix large enough that a cold write is noticeably slow.